**I fetched a fresh Access Transparency event from the Claude Activity Feed, asked for its inclusion proof right away, and got a 404. Did the event get dropped?**

That status only says the latest published checkpoint (the log's signed statement) does not cover the position you sent. With an index read from a served event's `transparency_log_leaf_index`, the condition is transient: a covering checkpoint follows shortly, so wait briefly and retry.

`GET /v1/compliance/transparency_log/inclusion`, a beta Compliance API endpoint, gives the same `404` for any other uncovered position, for example an index the feed never served. Such a position might never be covered. The response doesn't distinguish the cases, so you decide from where your index came.